If several activity types are sent to the Claude Platform Compliance API and one is unsupported, the error message points to which one. After the parameter name it gives the element's position in the array, followed by the broken rule:

```text
activity_types[].0: Input is not one of the permitted values.
```

Messages for non-array parameters go straight from the name to the constraint. Either form arrives with HTTP 400 as an `invalid_request_error`, the Compliance API's response to an invalid parameter value.